How does a C# program read a Claude response event by event? It describes the request in a `MessageCreateParams` object, starts a stream with it, and loops over the stream using `await foreach`. Each item that the loop receives has the type `RawMessageStreamEvent`. The Claude API C# SDK call that starts this stream is `client.Messages.CreateStreaming(parameters)`, and iterating its result a second time sends another request.

```csharp
await foreach (RawMessageStreamEvent evt in client.Messages.CreateStreaming(parameters))
{
    // one streaming event per iteration
}
```